**Hunting for a per-call switch**

For an hour, the developer of a restaurant inventory assistant has searched for a field to add to individual Claude calls, or a checkbox beside Claude Fable 5.2, that would send safety data to the company's own bucket.

The setting works at a different level. On Claude Platform, Enterprise Frontier Safeguards (EFS) is scoped to a workspace. EFS is a beta Zero Data Retention arrangement for eligible organizations, with Sealed Safety Data (encrypted prompts, responses, and model reasoning) written to customer-owned storage. After it takes effect, all requests in that workspace fall under it, whichever model they call.

That coverage is for Messages API requests. Data that features store for their own use, such as Files API uploads and Batch API results, is outside it. EFS is not HIPAA-eligible, so the workspace must never receive protected health information (PHI).